**Q: Before go-live with workload authorization grants from self-hosted Claude Managed Agents, what negative testing is left for me, given that the operator runs tests too?**

Most of it. The operator's tests try only two checks on these signed JWTs: `agent_id`, expecting `invalid_grant`, and `scope`, expecting `invalid_scope`. Confirm the untested checks in your configuration.

On the authorization server, a self-signed grant must fail on its signature, and so must a self-signed client assertion.

On the MCP server, send two requests. The first uses a working token with two letters near its end swapped. The second uses a valid token for another audience. Each must get `401`.